**Q: New to the Python Agent SDK here. I'm building a chat window and would like to receive partial output while Claude is still working on a message. Which setting does that?**

Use `include_partial_messages` in `ClaudeAgentOptions`. It is `False` by default, so partial message streaming events are left out of what you iterate over. With it set to `True`, the SDK includes those events and yields them as `StreamEvent` messages.

```python
import asyncio
from claude_agent_sdk import query, ClaudeAgentOptions


async def main():
    options = ClaudeAgentOptions(include_partial_messages=True)
    async for message in query(prompt="Create a Python web server", options=options):
        print(message)


asyncio.run(main())
```

Expect your loop to receive the `StreamEvent` type once the option is on.